**Reading the metrics when lower-severity bugs go missing**

Lower-severity bugs are thinning out of the review reports, yet the model digs through the code as thoroughly as ever. Meanwhile a larger portion of what it does report is correct (precision is up) and a smaller portion of the known bugs gets mentioned (recall is down). With Claude Sonnet 5, this pattern can signal over-filtering under a restrictive review prompt: investigations are happening but are not being converted into findings. The model's ability to find bugs has improved, so the recall figure can understate it.